**Does a null previous value mean Smart Reports was off?**

*I see `smart_reports_enabled` with `previous_value: null`, and my code converts null to false. So it was off before, correct?*

Not necessarily. For this update, a null `previous_value` means that the setting had not been set for the organization, so the plan default applied. Converting null to false throws that distinction away, so keep null as its own state.

Smart Reports are reports on how the organization uses Claude. Anthropic's Compliance API (`GET /v1/compliance/activities`) records a change to the setting that turns them on as an entry of type `smart_reports_enabled`, in the `updates` array of a `ClaudeOrganizationSettingsUpdated` activity. Both value fields are optional booleans that can be null.

```json
{
  "type": "smart_reports_enabled",
  "current_value": true,
  "previous_value": null
}
```